Send an 800-token prompt marked for caching to Claude Sonnet 5.5 on the Claude API and it is long enough; send it to Claude Sonnet 5 and it is not, because Sonnet 5 needs 1,024 tokens. Sonnet 5.5 shares the smallest threshold with Claude Sonnet 5.6, Claude Haiku 5.5, Claude Opus 5, 5.5 and 5.6, Claude Fable 5, 5.1 and 5.2, and Claude Mythos 5, 5.1 and 5.2. For these models the minimum cacheable prompt length is 512 tokens.